**Five good targets or twenty thin ones**

An analyst preparing for a weekly pipeline meeting is torn between bringing a long list of names and bringing a few companies she can actually discuss. She also needs to know which details to show for each.

The `deal-sourcing` skill in Anthropic's private-equity plugin (GitHub repository anthropics/financial-services) takes a side. It tells Claude to prioritize quality over quantity, saying "5 well-researched targets beat 20 generic ones". The output of its discovery step is a shortlist that gives, for each company:

- name
- description
- estimated revenue or size
- location
- founder/CEO name
- website
- why it fits the investment thesis

In the skill's example interaction, a search for founder-owned industrial services companies in Texas leads to a shortlist of 5-8 companies with key details. The revenue or size figure on the shortlist is an estimate.